**Q: Household not found in the first CRM. Does the pre-meeting skill try the second one?**

No. Under the Ask-Once, Then Route Convention, which the `pre-meeting` skill in Anthropic's Claude for Financial Advisors plugin uses when two connected systems overlap, a name that fails to resolve in the first system is not a reason to search the second. Claude is told to ask which system is the book of record as soon as the first search returns, whether it produced a match, several candidates, nothing or an unreadable error. The skill's sample wording is "I couldn't find the Hendersons in Wealthbox — is Redtail their book of record, or do they go by another name?" Its reason: which system holds the household is the advisor's to say.